To help her agents trust automated routing, the support manager at a car-sharing service asked for every label to come with Claude's full train of thought. The developer added a line to the Claude API classification prompt telling Claude to write out its reasoning before choosing a category. That instruction is risky: some Claude models might decline a prompt that asks them to write their reasoning.

A sturdier design asks for a one-sentence summary of the customer's request, which is what Anthropic's example ticket routing prompt does. The summary describes what the customer wants, and the intent label, meaning the category that the ticket belongs to, follows it:

```text
First, write a one-sentence summary of the request inside <summary> tags.

Then, output the appropriate classification label for the request inside an <intent> tag.
```

Agents see a line such as "The user was charged twice for one trip" beside the label.